**Default model in Anthropic's Computer Use Demo?**

Claude Opus 4.8, model ID `claude-opus-4-8`. The README of the Anthropic Computer Use Demo (the `computer-use-demo` folder in anthropics/claude-quickstarts) announces this in a note at the top and calls it "the latest model". The demo runs Claude Opus 4.8 with adaptive thinking, which means that the model decides for itself how much to reason. The developer still has influence over that decision, because the amount of reasoning is steered by a selectable effort level.